**A claim and its evidence: "switching effort mid-chat doesn't hurt the cache"**

Developers on the Claude Messages API sometimes repeat this claim after seeing it reported for a first-party product. For an API customer it cannot be accepted on that basis.

*Why the report does not carry over.* First-party product surfaces and the API use different serving paths. An observation about cache retention on one says nothing reliable about the other. A claim of this kind has to be tested with a probe sent through the API itself.

*What the mechanism suggests.* On the Messages API, effort can be set at the top level of a request, and that setting influences how the prompt is rendered. A conversation that changes its top-level effort partway through can therefore lose the prompt cache, either entirely or in part.

*What a probe found.* One test against the raw API used a current top-tier Claude model and compared two kinds of follow-up request:

| Follow-up request | Full prefix billed again |
|---|---|
| Top-level effort switched | 3 of 3 |
| Same effort kept | 0 of 9 |

*Where the claim is true.* Effort also has a per-message form, and that form keeps the cache. The condition matters: it works only on the models and `thinking` settings that accept per-message effort, so an app has to confirm that its own model and `thinking` configuration qualify.

A corrected version of the claim reads: on the Claude Messages API, per-message effort preserves the cache where it is accepted, and a mid-conversation change to top-level effort may not.